An IT administrator, Grace, has a terminal open and a group ID pasted from a chat message. She wants a quick look at that group's details without writing a program.

A single curl command against the Claude API's Get RBAC Group endpoint does it, provided her company is a Claude Enterprise organization, since the RBAC Groups API is offered to those organizations only. Grace puts the group's ID in the shell variable `RBAC_GROUP_ID` and her API key in `ANTHROPIC_API_KEY`, then runs:

```bash
curl https://api.anthropic.com/v1/organizations/rbac_groups/$RBAC_GROUP_ID \
    -H 'anthropic-version: 2026-10-21' \
    -H "Authorization: Bearer $ANTHROPIC_API_KEY"
```

The first line names the group in the URL, the second sends the optional version header, and the third passes the key as a bearer token. What comes back is an `RBACGroup` object for that ID.